`/cwc-setup` is the Claude Code command that prepares a machine for Anthropic's Agent Battle workshop. A participant launches Claude Code as shown below, so that shell steps run without a y/n prompt for each, and types the command. Claude installs dependencies, starts the local Minecraft server and bot, connects the bot to the event relay, and fixes problems such as Java, npm, ports, PEP-668 and stale processes. Setup ends with `▸ ready`, after about 90 seconds on a cold first run and about 25 seconds afterward. Without Claude Code, `./setup.sh` runs the same script and the participant does the troubleshooting.

```bash
claude --permission-mode acceptEdits
```

```
/cwc-setup
```